Anthropic's guide "Building effective AI agents" identifies the kind of organization that can win with AI agents. In the guide's words, it is the one "that can rapidly iterate between simple and complex approaches as business requirements evolve." The claim is about speed in moving between the two kinds of approach, with changing business requirements as the reason for each move.